# When the Claude Code binary won't run or won't stay running

Some Claude Code failures involve neither the network nor PATH. They come from the executable, the platform underneath it, or the process being stopped, and they can be grouped by what the message points to.

The first group concerns the fit between binary and system. `Error loading shared library` indicates the wrong binary variant for the system. `Illegal instruction` indicates a mismatch in architecture or CPU instruction set. Inside WSL (Windows Subsystem for Linux), `cannot execute binary file: Exec format error` comes from a WSL1 native-binary regression. On macOS, binary incompatibility appears under three wordings: `dyld: Symbol not found`, `dyld: cannot load` and `Abort trap`.

Windows has platform checks of its own. `Claude Code does not support 32-bit Windows` is answered by opening the Windows PowerShell entry that isn't the x86 one. Claude Code on Windows also depends on having a shell, either bash from Git for Windows or PowerShell, and the error that names this requirement is fixed by installing one.

A second group covers installs that stop partway. A bare `Killed` on Linux calls for freeing memory or adding swap space. The longer message `Installation was killed before it could finish` has no single remedy, since the right fix depends on the exit code. `Raw mode is not supported` during install is handled by rerunning the installer.

The last case happens later, in the middle of work. If `Bus error` or `oh no: Bun has crashed` appears while a session is running, the fix is to keep the executable readable.